After a month of testing a board-game rules assistant, a hobbyist developer assumes the old test conversations vanished when each run finished, and that the assistant's long-term notes fall under a "nothing is kept" arrangement seen elsewhere.

Both assumptions are off for Claude Managed Agents. Sessions are stateful resources, and their transcripts persist until the developer deletes them. A fresh context in the next session does not mean the earlier transcript was removed, so clearing out the test runs takes an explicit deletion. The long-term notes live in a memory store, the beta feature that keeps text documents across sessions, and memory stores are not eligible for zero data retention (ZDR). The one exception is self-hosted Managed Agents under Legacy ZDR.